**Q: How can I tell what a single Claude API call cost me? I'd like a number for each turn of my agent.**

Read the `usage` block that Claude API responses carry. It holds four token counts: `input_tokens`, `output_tokens`, `cache_creation_input_tokens` (cache writes) and `cache_read_input_tokens` (cache reads). Multiply each count by its per-million-token price, divide by 1,000,000, and add the results. This Python sketch takes the four prices as arguments:

```python
def turn_cost(usage, p_in, p_out, p_write, p_read):
    m = 1_000_000
    return (
        (usage.input_tokens or 0) * p_in / m
        + (usage.output_tokens or 0) * p_out / m
        + (usage.cache_creation_input_tokens or 0) * p_write / m
        + (usage.cache_read_input_tokens or 0) * p_read / m
    )
```

Supply current prices for your model, since rates can change. Cache read pricing differs by model, and 5-minute and 1-hour cache writes are priced differently.